A support lead at a logistics company noticed that Claude, working in Cowork, had stopped asking his agents for a go-ahead each time it updated a ticket through a connected tool. One approval now seemed to cover every later update, and he wanted to know when that became possible.

The record is in the Claude Compliance API activity feed. The activity `org_cowork_mcp_always_allow_enabled` shows that the "Always allow" option for connector tools in Cowork was enabled for the organization. With that option on, members can approve a connector tool that can make changes once and allow its later uses automatically.

```
GET /v1/compliance/activities?activity_types[]=org_cowork_mcp_always_allow_enabled
```

The setting concerns only tools that can make changes. Read-only connector tools are not affected by it, so this activity does not explain any difference in how lookup-only tools behave.